Kwame leads product at a small software company where decisions get made in chat threads and are then hard to find again. He would like to hear how a product executive at another company thinks about people and AI agents working together, and about making use of all that conversation.

Claude Academy's collection on human-agent teams includes "Turning conversation into knowledge: how Slack builds human-agent teams". It is a conversation with Jaime DeLanghe, Chief Product Officer at Slack. Kwame finds it in the group "Insights from companies building human-agent teams", next to Anthropic's own lessons. If he then wants to try the idea in his company's Slack, the same collection explains how to hand Claude Tag a first task in a channel.